**Supported storage for a customer-held EFS bucket?** One of our customers runs on Google Cloud. I assumed Enterprise Frontier Safeguards meant S3 or nothing.

Google Cloud works. With Anthropic's Enterprise Frontier Safeguards (EFS), a platform's customer can hold their own bucket in either of two services: Amazon S3 or Google Cloud Storage. Your customer can therefore use a Google Cloud Storage bucket, and a customer on AWS can use an S3 bucket. An encryption key of the customer's own is optional. Before they create the bucket, tell them that it's a lasting commitment: once a workspace uses the bucket, you can't delete its storage destination, and they should plan to keep the bucket, any key, and Anthropic's access to both.